The nextflow-development skill's troubleshooting reference, in Anthropic's bio-research plugin, shows how to set resource limits for an nf-core pipeline, with example flags for CPUs, memory and time:

```bash
--max_cpus 8 --max_memory '32.GB' --max_time '24.h'
```

It also lists commands for checking which resources are available on the machine:

```bash
# CPUs
nproc

# Memory
free -h

# Disk
df -h .
```